Match recaps for an amateur football league are generated over raw HTTP, with no SDK. The developer wants to record why each recap ended and how many tokens it used, but the handler that collects the text never sees either value.

The handler is reading the wrong kind of delta. A Claude Messages API stream arrives over raw HTTP as Server-Sent Events, and two event names look alike. `content_block_delta` carries incremental content, one token or chunk at a time. `message_delta` carries updates about the message as a whole, and that is where `stop_reason` and usage appear:

```
event: content_block_delta
data: {"type":"content_block_delta","index":0,"delta":{"type":"text_delta","text":"Hello"}}

event: message_delta
data: {"type":"message_delta","delta":{"stop_reason":"end_turn"},"usage":{"output_tokens":12}}
```

The fix is a second branch for `message_delta`. It reads `stop_reason` from the event's `delta` object and `output_tokens` from its `usage` object, while the existing branch keeps assembling the recap text.